**We're turning on Claude Approvals for the first time. Is there a ready-made policy I can paste in rather than writing one from scratch?**

Yes, Claude Approvals has a starter policy. When it's enforced, a change needs approval from two people, and that drops to one person when Claude's review passes. Save it as `.claude/approvals.yml`:

```yaml
# .claude/approvals.yml
version: 1
mode: observe
rules:
  - purpose: "A change takes two people. When Claude's review passes, one is enough and Claude approves."
    paths: ["**"]
    verdict: { claude: comments, seats: 2 }
    override:
      - { if: "claude/code_review = pass", verdict: { claude: approves, seats: 1 } }
  - purpose: "A change in a .claude folder takes two people."
    paths: ["**/.claude/**"]
    nested: inherit
    verdict: { claude: comments, seats: 2 }
```

As written it starts with `mode: observe`, so nothing is enforced until you delete that line. The second rule keeps files under `.claude/` at two people even when Claude's review passes.